Guest messages on a wedding-planning site are stored twice: once as typed in Japanese or Bengali, and once romanized for a search index. The developer feeds the romanized copy to Claude to draft thank-you notes, and asks for a word-for-word rendering of one English template for every family.

Both habits work against good multilingual output on Claude Platform. For optimal results, text should be submitted in its native script rather than in transliteration, which is the spelling of one language in another's alphabet. The request should carry the original Japanese or Bengali characters.

Cultural and regional context also matters, since effective communication often requires more than pure translation. The developer can describe the audience in the prompt, such as the family's region and whether the note goes to an elder or a friend, and can state the output language explicitly in the system prompt.